Difficulty routing, a design that reserves the big model for hard requests, saves money only across an app's full traffic distribution. A Claude cost-reduction search therefore prices a router on the full traffic frame and on nothing narrower. Routing also depends on a predictor, the component that judges how hard a request is. As long as that predictor is untested, the calculated savings remain paper-only.